**Got a 403 fetching a spend limit from the Claude API. Where's the specific reason in the response?**

Look in the response body at `error.details.error_code`. For the Get Spend Limit endpoint (`GET /v1/organizations/spend_limits/{spend_limit_id}`, beta organization API), that nested field holds the endpoint-specific error code: go into `error`, then `details`, then read `error_code`.

The code listed for this endpoint is `spend_limits_admin_api_writes_not_enabled`, which comes with HTTP status 403. Compare the field's value with that string to identify this error. The endpoint can also return the Claude API's general HTTP errors, so a failed call is not always this case.